A pattern of violating community standards can cost a person all public interaction within the Claude Code Action community for good. Such a pattern includes sustained inappropriate behavior, harassing an individual, or showing aggression toward or disparaging classes of individuals. In the Community Impact Guidelines, which community leaders follow to set consequences under the Code of Conduct of Anthropic's anthropics/claude-code-action repository, this is the fourth level, Permanent Ban.